# Troubleshooting: Delete Service Account Workspace Member (Claude API, beta)

These entries cover `DELETE /v1/organizations/workspaces/{workspace_id}/service_accounts/{service_account_id}`, the Claude API call that removes a service account from a workspace.

**The request was sent with an Admin API key and does not work.**
This endpoint does not take Admin API keys. Replace the key with an OAuth access token that has the `org:admin` scope. Such a token comes from running `ant auth login --scope org:admin` or from a workload identity federation rule.

**The response is HTTP 400.**
Check whether the workspace identified by `workspace_id` is archived. The endpoint answers 400 for archived workspaces. A membership that was already removed is not the explanation, since that case returns 200.

**The response is HTTP 403.**
Read `error.details.error_code` in the response body. The endpoint has one specific code at this status, `sandbox_egress_restricted`. It can also return the general HTTP errors that apply to any Claude API method, so look at the field before assuming which error occurred.

**The response is 200, but the service account is still in the workspace.**
Find out whether the target was the default workspace. A service account's implicit membership there, the one that exists without an explicit membership row, cannot be deleted with this call: the request succeeds as a no-op and the membership persists. Sending the request again gives the same 200 and the same outcome.

**An explicit default-workspace membership was deleted, and the account now shows as `workspace_user`.**
This is the defined behavior. Removing the explicit row makes the service account fall back to the implicit `workspace_user` membership instead of leaving the default workspace.